**Q: What's `{"type": "self"}` for in Claude Managed Agents, and how does it behave with session overrides?**

It's an entry for a `predefined_agents` list that names the agent itself, so copies of that agent can take on work. You can place it beside ordinary references:

```json
"predefined_agents": ["agent_01J8XkN5uT3vHpLqRfWdY2", { "type": "self" }]
```

The two entries react differently to agent configuration overrides supplied when the session is created. The `self` copies receive those overrides, exactly as the agent that the session runs does. The agent referenced by ID is unaffected and keeps its own configuration.

The entry works under `subagents` and under `workflows` in a `multiagent` block of type `multiagent_20261001`. Managed Agents is a beta feature (`managed-agents-2026-04-01`), and that type isn't available on Amazon Bedrock.